**Which fields matter in the `mcp-proxy` log when I'm checking a Claude Enterprise MCP tunnel, and how do I read them?**

Two fields of the `request completed` lines matter. `request_host` carries the connector's hostname, so use it to pick out the line for your test call. `status` carries the response from your MCP server.

| What you see | Meaning |
| --- | --- |
| `200` or `202` at the time of the request | The tunnel works. |
| `401` before sign-in | This is normal. |
| Any other status for the call | Find where the request failed. |
| No line for the call | Find where the request failed. |

Match the line to the moment of the request, because a success counts only when it appears at that time.